**I'm building my first curl call to allow a domain on one of our Claude Tag Bundles, and I'm not sure which headers belong on it. What does a complete set look like?**

The Claude API's example request for Create Bundle Domain, the beta endpoint that adds an allow or block rule to a Claude Tag Bundle, carries four headers:

```bash
-H 'Content-Type: application/json' \
-H 'anthropic-version: 2026-10-21' \
-H 'anthropic-beta: experimental-claude-tag-2026-10-21' \
-H "Authorization: Bearer $ANTHROPIC_API_KEY"
```

`Content-Type` declares the JSON body, `anthropic-version` and `anthropic-beta` carry the version and beta values, and `Authorization` passes your API key as a bearer token. Attach them to a POST to `https://api.anthropic.com/v1/organizations/claude_tag/bundles/$BUNDLE_ID/domains`, where `$BUNDLE_ID` is the Bundle's `capp_` identifier.